A university student uses Claude without paying and wonders what help she can get when something confuses her. Free Claude users have three kinds of support. They can read all of the help documentation. They can chat with Fin, Anthropic's AI support bot. And they can get account deletion support in cases where deleting the account through self-serve is unavailable. To reach help, she logs in to her Claude.ai account, clicks her initials or name in the lower left corner, and selects "Get help." The support messenger that opens lets her search help resources or put her question to Fin.